Choosing between chat and Cowork used to be a step that members of a Claude organization took before they started working. Anthropic removed that upfront decision for organizations in a beta announced on October 8, 2026, by making the two a single place to work. That combined experience is called unified Claude, and admins on Team and Enterprise plans opt in to it.